**We're on AWS, and a sister team runs on Google Cloud. A colleague told me that defining outcomes for Claude agents only works on the direct Claude API. True?**

Your colleague is mistaken. An outcome, which tells a session what the finished result looks like and how to measure it, is a feature of Claude Managed Agents, and it is offered in three places: the Claude API, Claude Platform on AWS, and Claude Models on Google Cloud (Anthropic managed). On all three it is in beta rather than generally available. The beta header for Managed Agents, outcomes included, is `managed-agents-2026-04-01`.